An operations director scans a defect dashboard and sees colored labels beside each row. She asks what separates a case waiting for a signature from one running against a deadline.

Those labels are status pills in the Quality Register, the live dashboard of nonconformance reports in the Claude for Manufacturing plugin. They use the plugin's existing semantic colors, because a published dashboard follows the house style and gets no new palette. The mapping is:

- `--critical` marks a customer-escape clock that is running, or a row that is overdue.
- `--warn` marks a row awaiting approval or blocked.
- `--good` marks a closed row.

A case waiting for sign-off therefore shows `--warn`, and one with a running escape clock or a missed due date shows `--critical`. Blocked and awaiting-approval rows share a color, so the director reads the status itself to tell them apart.